`SetExtraFields` is a method on params structs in the Anthropic Go SDK, the Go library for the Claude API. Calling it adds undocumented fields to the JSON body of a request. It is an alternative to `option.WithJSONSet()`, a request option that does the same job when passed alongside the call rather than invoked on the struct. The request option form looks like this:

```go
option.WithJSONSet("some.json.path", map[string]string{"my": "object"})
```